**What `codeSessionRetentionIncludeSshAndWsl` leaves in place**

`codeSessionRetentionIncludeSshAndWsl` (Claude Desktop 18.19841.0 or later) makes Claude Desktop on third-party (3P) delete idle SSH and WSL Code sessions, yet it deletes no file on the SSH host or inside the WSL distribution. Project files, worktrees, and Claude Code's own transcripts all stay. By default, Claude Code keeps these transcripts at any age, though they can be given an age limit. A WSL distribution is on the user's device, so the conversation of a deleted WSL session stays on that device.